WG Leads of the MCP Tasks and Events Working Group, a Model Context Protocol group, decide three matters autonomously: meeting logistics and scheduling, proposal prioritization within the Working Group, and triage and closure of in-scope SEPs (specification proposals). The last of these requires a documented rationale. Technical design within the group's scope is handled differently and is decided by WG consensus.